To choose the output directory when packaging a Claude skill into a .skill file, add that directory after the path of the skill folder:

```bash
scripts/package_skill.py <path/to/skill-folder> ./dist
```

The directory argument can be left out, in which case the command carries only the folder path:

```bash
scripts/package_skill.py <path/to/skill-folder>
```

Both forms run `package_skill.py`, the script that the skill-creator skill prescribes for its packaging step. That skill belongs to the financial-analysis vertical plugin in Anthropic's GitHub repository anthropics/financial-services.